**Catching broken MCP server entries in a Claude Code plugin**

An MCP server entry in a Claude Code plugin can be faulty in ways that are easy to miss. Its remote `url` might not be a valid absolute URL. It might use `${user_config.KEY}` to refer to an option that `plugin.json` never declares. Or it might be an entry that Claude Code would drop at load time. All three are flagged as errors by the MCP checks of `claude plugin validate`, which need Claude Code v2.1.281 or later.